**Reading an RBAC Group with the Anthropic Terraform Provider**

The Anthropic Terraform provider manages an Anthropic organization and its Claude Managed Agents resources as code. It is public beta pre-release software, and Anthropic warns that breaking changes may require updates to a configuration as development continues. Among its data sources, which read existing objects into a configuration, is `anthropic_beta_rbac_group`. It reads a single RBAC Group, where RBAC stands for role-based access control.

One input is enough. The String `rbac_group_id`, which is the ID of the RBAC Group, is the only required argument. The data source then exposes six read-only attributes:

- `created_at`
- `id`
- `name`
- `role_ids`
- `source_type`
- `updated_at`

Two of these describe the group's identity. The `id` attribute is a String holding the ID of the RBAC Group. The `name` attribute is also a String and holds the group's name, but uniqueness of names is not enforced, so more than one group can carry the same name. A configuration that needs to refer to one particular group should rely on its ID.

Two more attributes place the group in time. Both `created_at` and `updated_at` are Strings in RFC 3339 timestamp format. The first records when the RBAC Group was created, and the second records when it was last updated.